**When the browser returns nothing to the Claude add-in for Office**

A blocked host, absent CORS headers, an `http` address, or a slow MCP server can each leave the Claude for M365 add-in with no response from the browser. For the blocked-host case, the network allowlist has to include two hosts: the MCP server's own and that of its authorization server. On third-party platform deployments, this lack of a response shows up under a connector marked "Connection failed" as "Failed to fetch", "Load failed", or "timed out". Check every one of the four causes.